The `anthropic_beta_claude_tag_bundle` data source in the Anthropic Terraform provider returns six read-only attributes about a Claude Tag Bundle, a named set of access Claude can use in Slack. All six are Strings:

- `id`: the Bundle's identifier.
- `display_name`: the Bundle's name, always set.
- `description`: what the Bundle is for, null when it has none.
- `instructions`: instructions for Claude.
- `created_at`: the time the Bundle was created.
- `updated_at`: the time of the last change to the Bundle.